Jonas is building a writing app whose assistant tidies manuscript folders. He wants authors to see a "May I do this?" dialog before actions run, but in testing no dialog appears and the actions are refused.

His agent uses the Claude Agent SDK for TypeScript with `permissionMode` set to `"default"`, which is the right mode for interactive applications. The missing piece is the approval callback. In `"default"` mode, a tool call that needs approval and isn't covered by an allow rule (such as an entry in `allowedTools`) triggers the application's `canUseTool` callback. When no callback exists, the call is denied, which explains his symptom.

Jonas keeps `"default"` and supplies a `canUseTool` callback that shows the dialog to the author. The Python SDK offers the same mode through `permission_mode`.